Marisol runs operations for a small travel startup. During a billing review she switched off the key that a nightly itinerary job uses, and now the review is over and she wants that same key working again instead of handing the engineers a new one.

The Claude API has an endpoint for this, called Enable API Key. She sends `POST /v1/organizations/api_keys/{api_key_id}/enable` with the key's ID in the path, and the disabled key is turned back on. Its `status` becomes `active`.

Two limits apply before she makes the call. If the key has been archived or has expired, it can't be turned back on. And if the disabled key is an Admin API key, the only place to turn it back on is the Console.